Setting `trust proxy` to `true` is ruled out for production by the abuse-protection reference of the `build-mcp-app` skill in Anthropic's `mcp-server-dev` plugin. The value `true` trusts every hop. A client connecting directly to the MCP server can then send a forged header such as this one:

```
X-Forwarded-For: 160.79.108.42
```

The forged address lets the client claim the Anthropic tier, the rate-limit pool meant for traffic from Anthropic's IP ranges. The reference advises using the exact number of trusted hops instead.